A pop-up reminder in a browser extension is how a civil engineering firm currently asks staff to keep certain bid figures out of Claude chats. People dismiss it, and the developer who maintains it wants a real yes-or-no decision made by code that the firm runs.

Inference hooks provide that, but only to Claude Enterprise organizations. The firm builds an AI security server, which is an HTTPS service that Anthropic calls. For each governed request, Anthropic sends the server a signed `POST` that carries the conversation transcript, and the server responds with a verdict: allow or deny. An allow verdict has this body:

```json
{"action": "allow"}
```

The firm's administrator configures the URL that Anthropic posts to. If the firm is not a Claude Enterprise organization, Inference hooks are not available to it.